Someone who wants Claude to edit and save files in folders on their own computer, appear over any app at the press of a shortcut, or work in more apps and websites should download the Claude desktop app for Mac, Windows, or Linux (beta). Installing it isn't necessary for conversations, projects, memory, skills, uploads, voice, or connectors such as email, calendar, Slack, and Drive, since those behave identically on the web, on a phone, and on the desktop.